A fintech app's architecture lead gets an automated weekly roundup sorted by website: ten links from one forum, six from another. He cannot tell from it whether anything should change in the team's plans.

The Field monitor quickstart for Claude Managed Agents organizes its digest differently. Its instructions tell the agent to cluster posts by theme, not by source, and to name each cluster by the claim or shift. The example given is "inference-time scaling beats more params for reasoning" in place of "5 papers about o-series models". Every cluster gets a one-paragraph synthesis, the 2-3 strongest sources, and a "so what" line saying whether the finding changes how a builder should work today or is lab-only. A separate list names the people whose posts drove the most discussion in the window, judged by HN points, citations and RT velocity. The template calls this the "who to follow" delta.